A translation platform sends its Claude traffic to the `bedrock-mantle` endpoint of Amazon Bedrock. The developer wants Bedrock to block models that would store customers' text, but the command a colleague gave him changes only the `bedrock-runtime` endpoint.

What he needs is the retention mode `none` on `bedrock-mantle`, which keeps its own setting. This is part of offering zero data retention (ZDR) to eligible end customers. He opens AWS's data retention guide at https://docs.aws.amazon.com/bedrock/latest/userguide/data-retention.html, finds "Set account-wide data retention in a specific Region", and sends that request with the mode `none`.

He does so only in an AWS account that has ZDR, in each region that he uses, after checking his models' `allowed_modes` and noting the current mode. Projects with their own mode must be changed too. If the account or project serves Claude Fable, he leaves the mode alone and contacts his Anthropic account team.